**I thought `!` commands in Claude Code were free because they bypass Claude, but Claude replies after each one. Am I paying for that?**

Yes. Shell mode, the `!` prefix, runs the command without Claude interpreting or approving it, but Claude responds automatically once the output lands in the transcript. That's how `! npm test` gets you an explanation of the failures with no second prompt, and the response costs the same as sending a normal prompt.

If you only want the output added to the conversation context, with no reply, set `respondToBashCommands` to `false` in `settings.json`:

```json
{
  "respondToBashCommands": false
}
```